**Get Bundle Target (Claude Tag API, beta)**

Get Bundle Target returns one Bundle Target in Anthropic's beta Claude Tag API. A Bundle Target represents a Bundle's attachment to a Slack channel or Slack workspace. The endpoint returns 404 in two stated cases: when `target_id` is the identifier of another Bundle's Bundle Target, and when the Bundle Target was detached.

```
GET /v1/organizations/claude_tag/bundles/{bundle_id}/targets/{target_id}
```